**Q: I last used the Anthropic Python SDK with Bedrock in early 2025. As I remember it, the SDK couldn't work out the AWS Region itself and had no API key auth for Bedrock. Is that still right?**

Both points are out of date. The Bedrock support in the Anthropic Python SDK began inferring the AWS Region automatically in version 0.56.0, released on 2025-07-01. Bedrock API key authentication was added in version 0.88.0 on 2026-04-01.

A third change also came after you left: version 0.91.0, released on 2026-04-07, created a Bedrock Mantle client. Version 0.91.0 is therefore the first release with Region inference, API key authentication and the Mantle client together.